# Questions and answers on `anthropic_beta_external_storages`

These answers cover the data source in the Anthropic Terraform provider (public beta) that lists External Storage entries.

**Do I have to put `efs-2026-10-01` in `betas`?**
No. That value goes into the `anthropic-beta` header on its own, every time. The optional `betas` argument, a List of String, is for further values, which are sent alongside `efs-2026-10-01` and the provider's own `betas`.

**Why does `user_profile_ids = []` return no storage?**
An empty list matches nothing. The argument keeps only storage bound to one of the user profile IDs (`uprof_...`) that it lists. An empty entry inside the list is the way to match storage bound to no user profile.

**How many profile IDs fit in the filter?**
Up to 10 entries. Repeats are counted, so listing one ID twice uses two of the 10.

**Can I build an alert on `healthy`?**
Don't use it for monitoring. The field appears in the `active`, `available` and `draining` blocks of an item's `status` attribute and says whether the bucket passed its latest recorded check. A bucket can stop working while `healthy` still reads `true`. The neighboring `last_checked_at` field shows, in RFC 3339, when that check ran.

**`status.draining.removal_started` is true. Can the storage be recovered?**
No. This Boolean is true once a delete has begun removing the storage, and that can't be undone. From then on the storage can't be attached, and a further delete completes the removal.